# Worked example: two declined requests under `fallbacks` set to `"default"`

Anthropic announced on July 24, 2026 that the Claude API's `fallbacks` parameter had gained a default mode, in beta. The mode applies the fallback models that Anthropic recommends, matched to the refusal category. A fallback model is the model that receives a request again after it has been declined, and the refusal category is the category into which that refusal falls.

Consider an application that sends two requests to the Claude API. Each sets `fallbacks` to `"default"` and carries the `server-side-fallback-2026-07-01` header, which this mode requires. Both requests are declined.

**First request.** Its refusal belongs to a category for which Anthropic recommends a fallback model. The API retries the request on that recommended model.

**Second request.** Its refusal belongs to a category that has no recommended fallback. No retry takes place under the default mode, and the refusal stands.

The two requests used identical fallback settings and reached different outcomes. What separated them was the refusal category and whether Anthropic has a recommendation for it. The same rule explains why two retried requests go to whichever model Anthropic recommends for each one's own category: the recommendation is made by category, and the API follows it for every declined request that has one.